The Primary Owner of a small architecture practice on a Claude Team plan has drafted a page of writing rules and wants every colleague's Claude to follow them by the afternoon. Organization instructions do this in chat, Claude Cowork, and Claude Code, and setting them requires at least the Owner role on a Team or Enterprise plan. The steps are:

1. Find the Organization instructions section.
2. Enter the instructions in the text area, which holds a maximum of 3,000 characters.
3. Click "Save changes."

If her draft is longer than 3,000 characters, she has to trim it first. Changes may take up to an hour to take effect across Claude products, so a colleague who tries Claude ten minutes after the save may not see the rules applied yet.